**Q: My spreadsheet export has networks written like `tezos` and `Ethereum`. I assume the TRES wallet upload skill can cope with that casing, right?**

Yes, with a confirmation step. The `tres-wallets-upload` skill in the TRES Finance plugin for Claude Code covers network names from a CSV that are lowercase or mixed-case, and `tezos` and `Ethereum` are its own examples. It tells Claude to uppercase the name and fuzzy-match it to the nearest valid value of `ParentPlatform`, the enum that lists the platforms in the TRES schema.

The change is not meant to be silent. Claude is instructed to show a warning banner in the wallet preview that notes the normalisation and asks you to confirm it, so you can check the matched network before anything is uploaded.